Sessions that use the `gvisor` class are a reason to delay moving an Amazon EKS install of self-hosted Claude Managed Agents to `runc`, the standard container runtime. Updating the sandbox chart removes that class, so finish with those sessions first. When they are done and the sandbox values file `cma-values.yaml` names the `runc` class, change to the top directory of the archive for the server's release and update the existing install with `helm upgrade`:

```bash
helm upgrade cma kubernetes/chart --namespace cma -f cma-values.yaml --wait
```